**For the basic MCP errors, like bad JSON, a malformed request or an unknown method, what fields do I fill in? And where does a long explanation go?**

In the Model Context Protocol (MCP) schema version 2026-07-28, all three extend the `Error` object and share its fields. Each has a fixed `code`: -32700 for `ParseError`, -32600 for `InvalidRequestError` and -32601 for `MethodNotFoundError`. The `message` string is required and SHOULD be limited to one concise sentence. Longer material belongs in `data`, an optional field whose value the sender defines, such as detailed error information or nested errors. This `MethodNotFoundError` uses all three fields:

```json
{
  "code": -32601,
  "message": "Prompts not supported",
  "data": {
    "reason": "Server does not support the prompts capability"
  }
}
```